The Apple Foundation Models library from Anthropic is a Swift package that lets code use Claude through Apple's `LanguageModelSession` API. It falls in the category Anthropic calls libraries and integrations, meaning packages and compatibility layers that expose Claude inside another framework's API surface. Because of that design, it is not a general-purpose client for the Claude Messages API. That role belongs to Anthropic's client SDKs.